**`GetWeather` becomes `get_weather` in the Claude Java SDK**

`GetWeather`, used as the input class of a tool, gives that tool the name `get_weather`. The Claude Java SDK's tool runner, a beta helper that runs tools when Claude calls them and manages the conversation, converts the class name to snake case and uses the result as the tool name. No name string appears anywhere in the definition, as this class shows:

```java
@JsonClassDescription("Get the current weather in a given location")
static class GetWeather {
    @JsonPropertyDescription("The city and state, e.g. San Francisco, CA")
    public String location;
}
```